**Q: Is there one event for enabling the GitHub account allowlist and another for editing it? I can only find a single type.**

A: A single type covers both. The Compliance API records `github_app_link_allowlist_updated` when the organization's allowlist of GitHub accounts for the Claude GitHub App is turned on, when it is turned off, or when the accounts on it are changed. The type name alone therefore doesn't tell you which of those happened. Linking or unlinking an App installation is reported under other types, `github_app_installation_linked` and `github_app_installation_unlinked`. To pull the allowlist changes from the activity feed:

```
GET /v1/compliance/activities?activity_types[]=github_app_link_allowlist_updated
```